**I heard the Zoom plugin's Windows SDK examples only show how to pull video out of a meeting, not push your own in. True?**

No, they cover both directions. The `zoom-meeting-sdk-windows` skill in the partner-built Zoom plugin (anthropics/knowledge-work-plugins) includes `send-raw-data.md`, which shows how to send custom video, audio or share through a virtual camera, mic or share. On the capture side, `raw-video-capture.md` covers YUV420 video, recording versus streaming, and permissions, while `share-raw-data-capture.md` captures screen share as YUV420 frames. Two more media examples exist: `local-recording.md` handles local MP4 recording with its permission flow and encoder monitoring, and `custom-ui-video-rendering.md` builds a Custom UI with an active speaker plus gallery layout.